Phase 8 of `/plugin-dev:create-plugin`, the plugin creation workflow in Anthropic's plugin-dev plugin, has Claude verify that the README is complete. The README should cover overview, features, installation, prerequisites and usage. Some plugins need more: MCP (Model Context Protocol) plugins document their required environment variables, hook plugins explain hook activation, and plugins with settings provide configuration templates.